**Finding a team's ID and filtering token usage to that team**

To see token usage per team and then narrow a report to one team, an organization needs an identifier that stays the same everywhere. The Claude API's beta usage endpoint, `GET /v1/organizations/analytics/usage`, supplies one: each team (RBAC group) has a single tagged ID starting with `rbac_group_`, shared with the activity resources. Grouping by the dimension returns that ID in `group.rbac_group_id`; without `group_by[]=rbac_group_id` the field is not populated. The returned ID works directly in `rbac_group_ids[]`. Organizations with HIPAA readiness enabled get a 400 error from this endpoint.

```bash
curl -G https://api.anthropic.com/v1/organizations/analytics/usage \
    -H 'anthropic-version: 2026-10-21' \
    -H 'anthropic-beta: analytics-usage-cost-2026-08-24' \
    -H "Authorization: Bearer $ANTHROPIC_API_KEY" \
    -d 'starting_at=2026-09-01T00:00:00Z' \
    -d 'rbac_group_ids[]=rbac_group_012rppKaSVsmTo6NqRDXQXNF'
```